Group-based Claude Code settings are a feature of Enterprise plans. They let an Owner give each group of members its own Claude Code server-managed settings, where previously a single organization-wide configuration applied to everyone. The Claude changelog lists the feature as "Claude Code settings by group", under the department IT and admins and the account type Enterprise.